**One recipe, timed by gut feeling**

A meal-kit company uses the Claude API to rewrite recipes for different household sizes. Its developer has been changing how hard Claude is asked to work, trying a different recipe each time, and cannot tell whether the swings in speed come from the setting or from the recipe.

The fix is to hold the prompt still and vary only the effort level. Anthropic's thinking example "Comparing effort levels" does this: it sends one prompt at every effort level and compares tokens and time. For the meal-kit tool, the developer picks one representative recipe, submits that identical request once per effort level, and writes down the token counts and the elapsed time of each run. With those figures in adjacent columns, the cost and speed of the levels can be read on equal terms.